Every scanned version of a plugin showing the same error in one list response, including versions whose scans had `completed`, suggests that the Claude Plugins API might be unable to return scan results right now. Uploading is the wrong move then; check again instead. The sequence is a second read of the version a few minutes later, followed by listing the versions, and a different result at either step is the one to act on. A scanned sibling without the error means that this version's scan could not run, so get a new scan. The error is the `reason` `scan_unavailable` (hyphenated under the `ce-plugins-2026-09-01` beta).